# Reference card: which `thinking` settings Claude Opus 5.6 accepts

Messages API code carried over from older models often includes a `thinking` type that `claude-opus-5-6` rejects. This card pairs each setting with its outcome.

| Setting | Where it comes from | Result on Claude Opus 5.6 |
|---|---|---|
| `thinking` omitted | Any request | Accepted, with adaptive thinking on |
| `{"type": "adaptive"}` | Any request | Accepted |
| `{"type": "between_tools"}` | Claude Sonnet 5.5, where it turns off up-front thinking | 400 error |
| `{"type": "enabled", "budget_tokens": N}` | Models such as Claude Opus 4.6, 4.5 or 4.1 | 400 error |

**Replacing `between_tools`.** Drop the `thinking` parameter or switch its type to `"adaptive"`.

**Replacing a budget.** The error text for a budgeted request names the remedy:

```text
"thinking.type.enabled" is not supported for this model. Use "thinking.type.adaptive" and "output_config.effort" to control thinking behavior.
```

Effort is the setting that determines how much the model thinks. Its levels are `"low"`, `"medium"`, `"high"`, `"xhigh"` and `"max"`. In the Python SDK, a former budgeted call looks like this:

```python
client.messages.create(
    model="claude-opus-5-6",
    max_tokens=16000,
    thinking={"type": "adaptive"},
    output_config={"effort": "medium"},
    messages=[{"role": "user", "content": "..."}],
)
```

Treat `medium` as the starting point. Choose the final level by running your own tasks at several levels, not by mapping the old `budget_tokens` number onto one of them.